"What can I actually reach from Claude once this is set up?" A support team lead asks this before adding anything new to his team's tools. His group already uses Duvo, and he needs to kick off automated work, check on it, keep the backlog sorted and look at the numbers.

The Duvo plugin in the Claude marketplace connects a user's Duvo workspace, and its listing names what that connection is for: "start and monitor agent runs, manage case queues, and pull up Clarity processes and Pulse dashboards."

His needs line up with that sentence. Kicking off and checking work means starting and monitoring agent runs. The backlog is the case queue. For the numbers he can pull up a Pulse dashboard, and Clarity processes are available through the same connection. He begins by choosing "Add to Claude" on the Duvo listing.